# How Claude Code writes clock times: the `timeFormat` setting

Claude Code shows clock times in its interface. Two examples are the `done 6:05 PM` that closes each turn duration message and the timestamps in the transcript viewer. The `timeFormat` setting decides how these times are written. It needs Claude Code v2.1.257 or later and is valid in user, project, local and managed settings files. Its default is `"auto"`.

## Presets

Four values are built in:

- `"auto"` behaves as if the key were absent. Every time keeps its built-in format, and on the turn duration message that format follows your locale.
- `"12-hour"` uses a 12-hour clock.
- `"24-hour"` uses a 24-hour clock.
- `"24-hour-utc"` uses a 24-hour clock in UTC and writes `Z` after the minutes, as in `18:05Z`. The separate `timeZone` setting has no effect on this preset.

Running `/config` and setting **Time format** selects one of them.

## Patterns

A strftime pattern is a format string built from `%` directives. Claude Code treats any value with a `%` in it as a pattern. A value that has no `%` and matches no preset is handled as `"auto"`. Patterns are not offered in `/config`, so they have to be written into a settings file:

```json
{
  "timeFormat": "%H:%M"
}
```

With this value, times appear as a two-digit 24-hour clock, such as `18:05`.

In the transcript viewer, the pattern supplies the entire timestamp. A pattern made only of hours and minutes therefore shows no date there. Date directives put one in:

```json
{
  "timeFormat": "%Y-%m-%d %H:%M"
}
```

Both the turn duration message and the transcript viewer then display times like `2026-09-01 18:05`.